A consultant, Hannah, is bringing a client's existing Anthropic setup under Terraform. One item is a bucket record that was made earlier outside Terraform, and she assumes that importing it will switch it on the way a fresh creation would.

It won't. In the Anthropic Terraform provider, which is in public beta, the item is External Storage (`anthropic_beta_external_storage`), a bucket in the organization's own cloud account to which Anthropic writes inference data. A create activates the storage, and activation is when Anthropic checks the bucket. An import behaves differently: Terraform doesn't activate storage that it imports.

Hannah should plan on that difference. If the client's storage had not been activated before the import, bringing it into Terraform leaves it that way, because the activation step comes with a create and not with an import.